**Q: Sequence types in the Marketing plugin's email-sequence skill?**

There are eight. The email-sequence skill, part of the Marketing plugin in Anthropic's knowledge-work-plugins repository on GitHub, treats the sequence type as its first input and expects it to be one of these:

1. Onboarding
2. Lead nurture
3. Re-engagement
4. Product launch
5. Event follow-up
6. Upgrade/upsell
7. Win-back
8. Educational drip

Re-engagement and win-back appear as separate types, and upgrade and upsell are combined into a single one. The `/email-sequence` command's argument hint, `[sequence type]`, refers to this choice.